Shutting down an app's App Attest access to the Claude API begins with finding its integration at `platform.claude.com/keys/app-integrations` in the Claude Console. Integrations from all of the organization's workspaces appear there, with a **Workspace** column showing where each belongs and a **Workspace** filter for limiting the view. Each row ends in a three-dot **More actions** menu. Choosing **Revoke** from it and confirming completes the permanent revocation.